A coding agent trims old tool output to save space, and its developer needs to know exactly which piece of earlier reasoning was lost as a result.

On a Claude model with preserved thinking, such as Claude Opus 5.5, trimming an earlier message invalidates the `thinking` blocks after it. Send the beta header `thinking-binding-controls-2026-08-01` with `thinking.block_binding.prefix_mismatch_behavior` set to `"drop_block"`, then read the `input_transformations` array in the Messages API response. A removed block shows up like this:

```json
{"type": "thinking_dropped", "path": "messages.7.content.0", "reason": "prefix_binding_mismatch"}
```

The type `thinking_dropped` says that the thinking block was removed. The `path` indexes the `messages` array exactly as the agent sent it, so the developer can open the logged request body and look up `messages.7.content.0` directly to find the block.